**I script Claude Code with `claude -p` against Google Cloud's Agent Platform. How do I get fast mode for those runs?**

Use two flags on the command. In non-interactive mode, pass Opus 5.6 or Fable 5.2 as `--model`, and pass fast mode in the `--settings` value. Here is a single prompt on Fable 5.2:

```bash
claude -p "Summarize this project" --model claude-fable-5-2 --settings '{"fastMode": true}'
```

Fast mode gives lower latency at a higher per-token price. Check your version, since Fable 5.2 needs Claude Code v2.1.322 or later and Opus 5.6 needs v2.1.354 or later. Region matters too: outside the global region and the US or EU multi-region, the run proceeds at standard speed. Saving `"fastMode": true` in user, project, local, or managed settings won't replace the flag, because Agent Platform sessions don't apply it from there.